A genealogy website has an assistant that searches scanned parish records, and each search runs for several minutes on a background thread. One evening the Claude API was briefly overloaded, the request failed, and the whole program exited with a search half done.

The assistant uses async tools on the Messages API: a slow call gets a `tool_result` with `status: "running"` right away and its final result later. The Python SDK retries 2 times by default, so a short overload can end the loop while a call is still running. Anthropic's complete Python loop raises the count:

```python
import anthropic

client = anthropic.Anthropic(max_retries=10)
```

Ten retries usually take under a minute, or longer if the API says how long to wait. The loop still ends if the last retry fails or the SDK doesn't retry that error.